**Server-managed settings: where the policy is stored**

Server-managed settings keep an organization's Claude Code policy on Anthropic's servers or on the organization's own gateway. Claude Code also maintains a local cache of that policy, which it can apply at startup. The keys are identical to those used by the other delivery mechanisms (MDM or OS-level policy, the managed settings file, and the HKCU registry). What differs from one mechanism to another is the storage location and the shape in which the keys are written.